# How to list an MCP server's tools

A tool in the Model Context Protocol (MCP) is an executable function that an AI application can invoke. Before using any, a client finds out what the server offers. These steps apply to protocol version `2026-07-28`.

**1. Build `_meta`.** Every request carries the protocol version and the client's capabilities in a `_meta` object inside `params`. Clients should also put their identity there, unless configured not to.

**2. Send `tools/list`.**

```json
{
  "jsonrpc": "2.0",
  "id": 2,
  "method": "tools/list",
  "params": {
    "_meta": {
      "io.modelcontextprotocol/protocolVersion": "2026-07-28",
      "io.modelcontextprotocol/clientInfo": {
        "name": "example-client",
        "version": "1.0.0"
      },
      "io.modelcontextprotocol/clientCapabilities": {
        "elicitation": {}
      }
    }
  }
}
```

**3. Read the result.** A sample server returns `"resultType": "complete"`, a `tools` array, `"ttlMs": 300000` and `"cacheScope": "public"`. The `ttlMs` value is in milliseconds, so this list can be cached for five minutes. Each entry in `tools` has a `name`, `title`, `description` and `inputSchema`.

**4. Check each `inputSchema`.** It is an object schema with `properties` and a `required` list. The sample `weather_current` tool uses this one:

```json
{
  "type": "object",
  "properties": {
    "location": {
      "type": "string",
      "description": "City name, address, or coordinates (latitude,longitude)"
    },
    "units": {
      "type": "string",
      "enum": ["metric", "imperial", "kelvin"],
      "description": "Temperature units to use in response",
      "default": "metric"
    }
  },
  "required": ["location"]
}
```

Only `location` is required. The `units` string is optional, accepts three values and defaults to `"metric"`.

**5. Log who answered.** The result's `_meta` contains `io.modelcontextprotocol/serverInfo`, the counterpart to the request's `io.modelcontextprotocol/clientInfo`. Both give identification and versioning information meant for display, logging and debugging.